Ravi maintains services written in three different programming languages, and the AI coding agent he uses touches all of them. He wanted one set of engineering guidance for the agent instead of a separate one per language. Codetenet, a plugin in the Claude marketplace from Kasadara Technology Solutions, is pitched at that need. Its listing calls it a "comprehensive, language-agnostic software engineering skill," meaning that it is not tied to any single programming language. According to the listing, it guides AI coding agents through eight areas of work: architecture, implementation, debugging, refactoring, security, performance, testing and code reviews. The guidance, the listing says, draws on "established engineering principles and laws." Ravi can install it with the "Add to Claude" button on the Codetenet page.